**Q: I got an invite to a Claude artifact at my work email, but my Claude account uses my personal address. How do I open it?**

Your existing account can work. Open the email from Claude, which shows the email address of the person who invited you and the access you'll have. Click "View invitation" and sign in to your Claude account in a web browser, even though it uses a different address. Then click "Accept with this account." People signed in with the invited address click "Accept and open" instead. If you see "This invitation isn't available," sign in with the address the invitation was sent to. Email invitations to artifacts are a beta feature.